Claude apps gateway has a worked example for Google Cloud in which the gateway container runs on either Cloud Run or GKE (Google Kubernetes Engine). Claude Code clients connect to the gateway over HTTPS, and the gateway forwards their model requests to Google Cloud's Agent Platform, which serves as the model upstream. The configuration is a working example for customer-managed infrastructure. It is not a supported production deployment, so its intended use is to show how the pieces fit together before you adapt them to your own environment.